**Giving Claude files that last between conversations**

A developer who wants Claude to save notes in one session and read them in the next has two jobs: declare a tool in the Claude API request, and supply the code that performs the resulting file operations. Claude only asks for those operations, so the application needs a handler covering each command. Paths outside `/memories` have to be rejected by it, which blocks path traversal. The feature built from these two steps is the memory tool, declared in `tools` as `{"type": "memory_20250818", "name": "memory"}` on Claude 4 and later models.